`MMS200MI_SearchItem` and `MMS200MI_GetItmBasic` are the Infor M3 calls with which the Claude for Manufacturing plugin reads the part master; the Oracle NetSuite equivalents are the `item` and `assemblyitem` records. `MMS200MI_GetItmWhsBasic` and `MMS200MI_GetItmWhsBal` give the item at a warehouse. `MMS060MI_List` gives on-hand stock by location and lot, matching NetSuite's `inventorynumber` and `location`, and its `BatchNumber` field is the lot.